A radio station's broadcast technician wrote instructions for switching to the backup transmitter, assuming every step would work. During a storm, step four didn't, and the volunteer on duty had nothing telling her what to try next. The `/runbook` skill in Anthropic's Operations plugin advises against writing only for the case where everything succeeds. Its second tip is to "Include failure modes", meaning what can go wrong at each step and what to do about it. The skill's template for a runbook, a step-by-step procedure for a recurring task, provides places for this. Every step in the Procedure section ends with the line:

```markdown
**If it fails:** [What to do]
```

A separate Troubleshooting table lists Symptom, Likely Cause and Fix. The technician can go back through the switchover and record, step by step, the possible failure and the response.